**I switch between two organizations in Claude Code, and one of them uses in-app Google sign-in. Will that sign-in survive when I run `claude auth login` for the other one?**

It won't. When `claude auth login` signs in another organization or another Claude account, Claude Code deletes the in-app sign-in, whether it's Google, Workforce Identity, or Entra ID. The same happens when your sign-in to the organization that manages Claude Code through the Enterprise Admin Console ends. In these cases Claude Code deletes the in-app sign-in without revoking it. `claude auth logout` differs here, because it revokes in-app Google sign-in at Google.

If the same Claude account signs in to the same organization again, the in-app sign-in stays.